Notion and Anthropic have a partnership around AI-assisted development, and claude.com hosts an on-demand webinar that presents it. One Anthropic speaker from Applied AI and three Notion speakers, two of them software engineers and one a product manager, are featured in the session. Its title is "Building with Claude Code: Inside Notion's AI development workflow."